**Q: My Slack GIFs are just flat circles and stars on a plain background, and honestly they look dull. What does the slack-gif-creator skill suggest for making them richer?**

The slack-gif-creator skill in Anthropic's anthropics/skills repository offers advice on depth and on the shapes themselves. For visual depth, it suggests gradient backgrounds, made with its `create_gradient_background` helper, and layering several shapes, for example a star with a smaller star inside it.

To make shapes more interesting, it says not to stop at a plain circle and to add highlights, rings or patterns. A star can get a glow if you draw larger, semi-transparent versions behind it. The skill also recommends combining shapes, such as stars with sparkles or circles with rings.